**Logging `bill_to: "user_profile"` requests (Claude API Linked billing, beta)**

Setting `bill_to` to `"user_profile"` in `billing_policy` bills a Claude API request to the customer whose Claude organization is linked to the user profile that you name. Requests that send `billing_policy` need the beta header `user-profiles-billing-2026-10-01`. A billed request that succeeds returns a normal response, and no response says who paid. Record each request sent with `bill_to: "user_profile"` in your own logs.